**Questions and Answers: Where Claude Consumer Data Is Processed**

These answers apply to Anthropic's consumer products, such as Claude Free, Pro and Max, and to Claude Code used from accounts on those plans.

*Can my data be processed in another country?*

Yes. Anthropic is a global company, and it may process data in the different countries where it or its partners operate.

*What protects data that leaves the EEA or the UK?*

When Anthropic transfers data outside the European Economic Area (EEA) or the United Kingdom, it ensures protection through two mechanisms: adequacy decisions and Standard Contractual Clauses, abbreviated SCCs.

*What is an adequacy decision?*

It is the basis for transfers to countries that the European Commission has recognized as having adequate data protection standards. The recognition concerns the destination country, and it comes from the European Commission.

*What are Standard Contractual Clauses?*

SCCs are clauses that Anthropic includes in legal agreements with its partners. Their purpose is to ensure that the appropriate data protection standards are in place.

*How do the two mechanisms differ?*

An adequacy decision rests on the European Commission's assessment of a country. SCCs rest on a legal agreement between Anthropic and a partner.

*Is my data also encrypted?*

Yes. For Claude Free, Pro and Max users, including those working in Claude Code, data is encrypted automatically while in transit and while stored, which is also called at rest. Encryption is a technical protection that Anthropic lists separately from the transfer mechanisms above.